**Troubleshooting: the MCP tunnel client's `doctor` check doesn't pass behind a forward proxy**

*Applies to:* Claude Enterprise MCP tunnel stacks that send their connections to Anthropic through an HTTP forward proxy. The tunnel client's `doctor` command shows how the client connects.

**Running it on Helm.** Let the rollout finish, and confirm that the pod list holds no old pod. Then run `doctor` on every listed pod, substituting its name for `<pod>`. Use your install's name if it isn't `mcp-tunnel`.

```bash
kubectl -n mcp-tunnel get pods -l app.kubernetes.io/component=gateway
kubectl -n mcp-tunnel exec <pod> -c tunnel-client -- \
  /tunnel-client doctor --config /etc/tunnel-client/config/tunnel-client-config.yaml
```

**Symptom: the `path` lines start with `SKIP`.** This isn't a fault, because the `auth` check tests the connection. Success means that both `relay.anthropic.com` hostnames show a `path` line naming the forward proxy and an `auth` line starting with `OK`.

**Symptom: a hostname lacks a `path` line that names the forward proxy.** Give the tunnel client the forward proxy's address, which on Helm belongs under `tunnel.client.extraEnv`. Delete any `NO_PROXY` entry matching the hostname, and apply the change to the stack.

**Symptom: an `auth` line starts with `FAIL`.** Rerun the command before changing anything, since a deployment at Anthropic can produce a short-lived failure. After a second `FAIL`, review the address and the forward proxy's settings, and look up the message among the tunnel client errors. One setting is required of every forward proxy: no time or size limit on the connection.

In either failing case, stop, fix the cause, and run `doctor` again.